`CLAUDE_CODE_DISABLE_MCP_TASKS`, set to `1` under `env` in Claude Code managed settings, turns off background jobs in the Code sessions of Claude Desktop on 3P. These jobs, available in 19.28495.1 or later, let a remote MCP server's tool keep running after Claude ends its turn, with Claude starting a new turn when the job ends. New managed settings can replace Claude Desktop's policy, including the sandbox, so administrators should follow Anthropic's procedure for adding a key to Claude Code managed settings.